Porting an application from the Claude API to Amazon Bedrock changes the string that names Claude Opus 4.7, since Bedrock's model IDs carry prefixes. Which prefix applies depends on the Bedrock platform being targeted. For Amazon Bedrock (bedrock-runtime), the prefix is `global.anthropic.` and the complete ID is:

```text
global.anthropic.claude-opus-4-7
```

For Amazon Bedrock itself, the prefix is only `anthropic.`, which gives:

```text
anthropic.claude-opus-4-7
```